Because the portfolio analytics platform is not a system of record and its portfolios are point-in-time artifacts, each review needs to keep the data behind its own figures. The answer is a dated saved household per review, named `"{Household Name} — Rebalance Review {YYYY-MM-DD}"`, with earlier ones left to accumulate. A name is never reused: uniqueness among the advisor's saved portfolios and households is judged on trimmed, case-sensitive text, so a same-day rerun gets a short suffix. This naming convention is set by the portfolio-rebalance-review skill in Anthropic's Claude for Financial Advisors plugin.